An engineer at a weather-data startup must tell an Owner which certificates are legitimate on their Claude Enterprise MCP tunnel. His notes cover only the production cluster, but there is also a second Helm install in that cluster and a stopped Docker Compose install on a spare machine.

The check of an MCP tunnel begins with a list of the certificate authorities (CAs) in use, and that list has to cover every install of the tunnel. He prints the CA fingerprint for each one, including stopped installs and installs that share a cluster or host with another. On Helm, he uses each install's own name and cluster context. On Docker Compose, he uses that install's own deployment directory. The Owner then compares the list with **Certificates** on the tunnel's page. Completeness matters because revoking a CA makes requests fail immediately on any install still using it.